Access Transparency events depend on the Compliance API for delivery only. Where Access Transparency is enabled, Anthropic records each view of covered content by its personnel whether the Compliance API is on or off. Reading those `anthropic_access` events requires the Compliance API to be on. After it is turned back on, the Activity Feed returns the events that were recorded during the time it was off.